**Q: We've got one test that passes on my laptop and fails in CI, and another that's just flaky. Who would the On-Call Kit's example send these to?**

They go to different owners, provided a second condition holds in each case. In the fictional correlation table of `test-failures.md` in Anthropic's On-Call Kit, a test that is green locally, red in CI, and reads wall-clock time or the network usually has a hermeticity bug in the test itself. It is routed to the test owner via CODEOWNERS and is not an infra incident. A separate row covers one test flaking over 10% with flakes clustered on one runner class. It points to resource contention on that class, routes to the runner-infra owner, and suggests a temporary skip with an expiry. That row is marked unverified, so it is a hypothesis.